**Audit logs in Claude Enterprise**

Audit logs in Claude Enterprise are the record of admin and member actions: who did what and when. They are metadata-only, with no prompts and no completions. An organization pulls them through the Compliance API alongside the conversation record, so one record carries both events and content. When someone asks for the content of a conversation, audit log metadata alone is the wrong answer.